A pharmacy-supply wholesaler runs an order-status chatbot on the Claude API. Its developer owns a scored set of test questions, but lately has been rewording the awkward questions whenever the bot gets them wrong, and the rising score no longer means much.

Eval hill-climbing fits this case, and it reverses that habit. An eval is a set of test cases with a way of scoring the app's answers. Hill-climbing, reached through the `/claude-api hillclimb` command, improves a Claude-powered app step by step against an eval that stays fixed. Every edit goes into the chatbot's codebase, and the test questions and their scoring remain as they are. With the yardstick held constant, a change in score can be traced to a change in the app. The developer restores the original questions, enters `/claude-api hillclimb`, and lets the edits land in the code.